**Q: I'm new to Claude Code internals. When a built-in plugin records an analytics event, does it hit the network right away, or when does it get sent?**

It is queued first. Claude Code's `telemetry` mod, the built-in plugin behind `$.telemetry`, sends rows in batches, and each batch is one POST to the event-logging ingest. Three things trigger a send: a few seconds passing after the first row was queued, a hundred rows waiting (which sends at once), and the end of the session. Each POST uses the session's own credential, obtained from `$.session.authorize()`, and that credential is resolved for each batch rather than once at startup.